**We run our own OpenTelemetry collector. I figured I'd point the Claude Office add-in at its gRPC port like our backend services. That works, doesn't it?**

It won't: gRPC isn't supported, because the add-in runs in a browser WebView. It posts traces over OTLP/HTTP instead. To route them to a collector you operate, set the `otlp_endpoint` manifest key to the collector's base HTTPS URL. The add-in appends `/v1/traces` itself, so that path is not part of the value you supply. When `otlp_endpoint` is left unset, no custom collector is configured. The key is passed to `build-manifest.mjs` in the `claude-for-msft-365-install` plugin.